The tunnel access restriction is a control that Anthropic applies to MCP tunnels in Claude Enterprise, and it stops callers on the internet. It doesn't rule out injection: a system positioned between Anthropic and your proxy can still send its own requests to the proxy. The tunnel's TLS session, which encrypts traffic from Anthropic to the proxy, offers no proof that Anthropic originated a given request. For that reason each MCP server has to authenticate its callers.